`BetaTokenTaskBudget` is the type for task budgets in the Claude API Java SDK. It is nested inside a `BetaOutputConfig` through `.taskBudget(...)`, and that config is set on the request with `.outputConfig(...)`:

```java
.outputConfig(BetaOutputConfig.builder().taskBudget(BetaTokenTaskBudget.builder()...))
```

The `...` stands for the rest of the builder chain. Task budgets are in beta, so the request is sent through `client.beta().messages()`.